With Resumable Messages enabled, the Claude API treats a refusal (a safety classifier's decline) differently in two respects. The block that was interrupted is left out of `content`. The response can also include a token that lets the app resume on another model, though it is not always returned. That resume token replaces the fallback credit token, the one otherwise redeemed to avoid paying for a second cache write.